The approval page in signing in with Claude (beta) omits the organization choice under two conditions: the request holds only sign-in scopes (`openid`, `email`, `profile`, `offline_access`), and it has no `connection_type`. Such a request doesn't need an organization. Every other request, Linked billing included, needs one of the person's Claude organizations. Sign-in makes no use of `connection_type`, `connection_auth_target` or `user_profile_id`, so all three are left out. The app's **Who can link** setting can still restrict sign-in to members of your organization.